**Why does revoking the old CA come last when replacing the certificate authority on a Claude Enterprise MCP tunnel? Wouldn't it be tidier to pull it early?**

Pulling it early can break traffic. Revocation applies immediately, so every install still depending on that certificate authority (CA) begins failing requests the moment an Owner revokes it. The failures continue until one of two things happens: an Owner adds the CA to the tunnel again, or you replace it.

Suppose you run two clusters and one of them hasn't picked up a certificate from the new CA yet. An early revocation takes that cluster down. For this reason, the old CA stays active until a tool call through the tunnel succeeds, and only then does an Owner revoke it.